**Briefing: Administering Qodo Review Standards with the Qodo Standards Plugin**

*For engineers who set up how their team's repositories are reviewed.*

**What it is.** Qodo Standards is a Claude marketplace plugin in the Engineering and Code categories. It supplies workflows, described on its listing as optional, for discovering Qodo rules and administering standards. Of its two skills, `qodo-manage-standards` handles administration, and the other is named `qodo-get-rules`.

**What the administration skill does.** The description of `qodo-manage-standards` begins: "Discover, configure, and manage Qodo Review Standards using managed tools through MCP or the CLI." MCP is the Model Context Protocol, and CLI stands for command-line interface. The skill's managed tools can be reached through either one.

**When it applies.** The uses listed for `qodo-manage-standards` include these two:

- Setting up a skills/plugin repository for reviews.
- Mapping review skills to target repositories.

An engineer who needs a repository of skills for reviews is in the first case. An engineer who has review skills and wants them mapped to particular target repositories is in the second.

**What the developer tier means.** The listing for Qodo Standards shows the developer tier Verified. In the Claude marketplace, a plugin with this label comes from a developer whose identity has been verified by Anthropic. The definition concerns who the developer is, and the listing offers a "Learn more" link beside it.

**Where to find it.** The plugin's page is claude.com/marketplace/plugins/qodo-standards, where an "Add to Claude" button opens in a new tab.